A new Claude Desktop ADMX template does not break existing deployments: profiles and Group Policy Objects built on an earlier Claude template keep working. Replacing the earlier template becomes necessary when you want a setting that only the new ADMX template lists. In a Group Policy central store, the replacement means overwriting two files, `Claude.admx` and `en-US\Claude.adml`, with the newly exported versions.